A chat bot at a travel booking company tells team leads how much their people use Claude Enterprise and what spending cap applies to each person. Its author built a small switcher that swaps between two secrets, one per kind of data, believing that each API needs its own credential.

The switcher is unnecessary. One Enterprise Admin API key can hold scopes (the permissions selected for a key) from several APIs at once. For this bot, a single key carries both:

* `read:analytics`, which reads engagement, adoption, cost, and usage reports through the Claude Enterprise Analytics API, plus token usage and cost reports through the Usage and Cost Analytics API
* `read:spend_limits`, which reads the spend limit that applies to each member and members' increase requests through the Spend Limits API

The primary owner selects these two scopes, because an organization owner can select only Compliance API scopes.